**Q: Can I control how hard the model works for a Claude Managed Agents agent on Amazon Bedrock? And will a later update reset that setting?**

Use the object form of `model` in the beta Create Agent endpoint (`POST /anthropic/v1/agents`) and add the optional `effort`, which sets how hard Claude works on each inference call. It accepts a bare level string such as `"low"`, `"medium"` or `"high"`, or an object such as `{"type": "high"}`.

```json
"model": {"id": "us.anthropic.claude-sonnet-5-5", "effort": "high"}
```

When you omit `effort`, the model's default level applies, if the model has one. An agent update that omits `effort` and sends the stored model ID keeps the stored level, provided the model still accepts that level.